`write:ip_allowlist` is unusual among the write scopes of an Enterprise Admin API key because it includes reading: it can both read and replace the organization's IP allowlist. The narrower `read:ip_allowlist` only reads that list. Other write and delete scopes for these keys leave read endpoints uncovered. The Admin API IP allowlist endpoints that both scopes apply to are in beta for Claude Enterprise.